Marcus maintains the sign-in service at a logistics firm and has been asked to let AI applications connect to the firm's MCP server. He would rather not keep a database table of every application that has ever signed up.

CIMD, short for Client ID Metadata Document, removes that table. As the auth reference of the `build-mcp-server` skill in Anthropic's mcp-server-dev plugin explains, the MCP host (the connecting application) publishes its client metadata at an HTTPS URL and uses that URL as its `client_id`. Marcus's authorization server fetches the document, validates it and proceeds with the auth-code flow. There is no registration endpoint and there are no stored client records.

MCP spec 2025-11-25 promoted CIMD to SHOULD, making it the preferred method. Marcus advertises support by setting `client_id_metadata_document_supported: true` in his OAuth authorization server metadata.